**Our company docs live in a wiki. What can the HR plugin from Anthropic's knowledge-work-plugins repo use for that sort of thing?**

The category to look at is knowledge base, which the `human-resources` plugin's files write as the placeholder `~~knowledge base`. Two MCP servers are included for it: Notion and Atlassian (Confluence). Guru and Coda are listed as other options, not as included servers. The placeholder stands for whichever tool you connect in that category, and because the plugin describes its workflows by category rather than by product, any MCP server in the knowledge base category works.